Before binary files can be uploaded to or downloaded from Box through Claude, an administrator has to enable the relevant Box MCP Server tools. Administrators also decide more generally which tools are available, and the permissions and governance controls already set in Box remain in force. These are the access terms for the Box connector, the Claude marketplace integration for enterprise content in Box.